Moving from Claude on the web to Claude Mobile, Claude Desktop, Claude Cowork, or Claude Code does not change how Fable is limited or paid for. A Max subscriber faces the same cap of 50% of weekly usage limits in each of them, and a Pro subscriber needs usage credits (payment for usage beyond the plan) in each of them. Across these five products, one set of limit and credit rules governs Claude Fable 5.2, Fable 5.1, and Fable 5.